**Q: I saw something called UKG Bryte in the Claude marketplace. What is it actually for?**

UKG Bryte is a plugin listed in the Claude marketplace that brings an organization's UKG HR and workforce data into Claude. Its uses fall into three groups. A user can find people in the company and look at org charts, check time-off balances, and request time off and then track those requests. Someone who wants to know who sits on a particular team, or how much leave they have left, can ask inside Claude and get an answer drawn from their organization's UKG records.